Claude SMB Workshops are hands-on sessions that Anthropic offers small business owners in cities across the country. Past workshops were held in Raleigh, NC; Tampa, FL; Bentonville, AR; Savannah, GA; and Memphis, TN. Owners who can't attend can join a partner-led virtual webinar, with past ones from Atlassian, Alignable, TikTok, Clay and Xero, or take the free AI Fluency course.